**Checking a self-issued CA before uploading it to a tunnel**

A bundle of several certificates, or a certificate larger than 8 kB, does not qualify for upload to a Claude Platform MCP tunnel (research preview): exactly one certificate in PEM encoding is expected. Its authority status must be declared as `CA:TRUE` in a critical `BasicConstraints` extension, `keyCertSign` must appear in `KeyUsage`, and a `SubjectKeyIdentifier` extension must exist. These are requirements for the tunnel's CA (certificate authority) certificate, relevant to teams using their own PKI in place of the setup component.